**Q: What exactly does Claude's skill and plugin scanning look at? Our plugins bundle skills and hooks, and we also connect MCP servers.**

On Enterprise plans, skill and plugin scanning checks third-party skills and plugins that a member or owner uploads. That covers standalone skills, plugins, and the skills bundled inside a plugin. Hooks are scanned when they ship as part of a plugin, so your plugin's hooks are included.

Your MCP setup falls outside it. MCP servers aren't scanned at this time, and skills shared through a connected MCP server aren't covered either. Those skills follow the same trust model as other MCP tools.